**Remote tools that stop when the laptop closes**

Priya runs long builds on a Linux server from her MacBook, and she used to leave Claude Desktop open overnight so that Claude's extra tools would keep responding.

Those tools come from MCP (Model Context Protocol) servers in her desktop settings. Claude Desktop v2.7032.0 (2026-09-22) changed how SSH sessions in the Code tab run them. On the new connection engine, which uses the computer's own OpenSSH and is the default on macOS and Linux, the servers from desktop settings were moved to run under Claude Code on the remote machine. Their tools therefore keep working while the app is closed.

Before closing the app, Priya should look at the session's MCP list. It says when a server isn't installed on the remote host, or when the host already has its own.